Before each prompt tweak, the developer of a recipe app copies the meal-planning assistant into a new agent named "planner-v2", "planner-v3" and so on, afraid of overwriting a setup that worked. Claude Managed Agents makes this copying unnecessary. The agent object is immutable per version: an update that changes the agent produces a new version and does not alter the earlier one.

In the Ruby SDK (`client.beta`), the tweak is one update to the existing agent:

```ruby
updated_agent = client.beta.agents.update(
  agent.id,
  version: agent.version,
  system_: "You plan weekly meals. Always include a shopping list."
)
puts "New version: #{updated_agent.version}"
```

When the app starts a session, it can name a version in the hash form `agent: {type: "agent", id: agent.id, version: agent.version}`. The history of one agent is available through `client.beta.agents.versions.list(agent.id)`.